"If two agents could answer differently, it goes in the rulebook" is the test for which translation choices get settled up front in the Claude Code Migration Kit. The rulebook is drafted in conversation with Claude, backed by agents who survey the codebase for facts such as "how many struct fields", and audited by adversarial reviewers assigned one mistake class apiece. Its template, `templates/RULEBOOK.md`, is copied into the target repo as `migration/RULEBOOK.md`. It is one of Step 1's three artifacts, built alongside the dependency map and the gap inventory and audited jointly with them.